**Q: I'm building my own coding agent. Is the claude-api skill limited to Anthropic's named partners, or could I include it too?**

You can include it. Anthropic says any coding agent can bundle the claude-api skill to give its users expertise around the Claude API, and it points builders of tools where developers write Claude API code to the open source version at `anthropics/skills`. For setup, Anthropic's bundling guide walks through the process in about 20 lines of CI (continuous integration). Anthropic also says the skill stays current automatically.